**The /test-cards command in the Stripe plugin for Claude**

`/test-cards` is a command in the Stripe plugin for Claude that gives quick access to test card numbers:

```
/test-cards
```

The numbers cover different scenarios. The plugin's marketplace listing on claude.com names three examples of such scenarios: declined payments, 3D Secure and fraud testing.